Sub-agents from the Claude Agent SDK handle specific subtasks in the AirOps agent runtime, such as research, drafting and evaluation, with isolated context windows. AirOps CEO Alex Halliday said: "Sub-agents are a must-have for managing the context window. Context management has been the single biggest thing that improved our quality." AirOps pairs them with hooks, which let the team add determinism and validation at specific points in a workflow while keeping autonomous behavior elsewhere.